A build engineer supports a team whose laptops run different Claude Code versions. One colleague sent him a screenshot of unreadable minified code followed by a stack trace containing `ENOENT ... uv_cwd`. Another colleague, making the same mistake, got a single clear sentence.

Both had started `claude` from a directory that had been deleted. Before v2.1.239, Claude Code crashed in that situation, writing minified bundle source and the raw `ENOENT ... uv_cwd` stack to stderr. From v2.1.239 on, it reports the problem directly, for example:

```text
The current directory no longer exists (it was deleted or moved). Start Claude Code from an existing directory.
```

The engineer told the first colleague that the crash came from an older version launched in a missing working directory, and that moving to a directory that exists and running `claude` again would get the session started.